**Q: New to Claude Science in Claude. Is there still a way to draw or tweak a molecule by hand?**

Yes, with the molecule sketcher, which works on a computer. You reach it through a molecule file:

1. Ask Claude for a molecule file.
2. Open that file.
3. Select **Edit** and draw your changes.
4. Select **Done**.
5. Select **Save**, and Claude saves your edit.

Don't stop at **Done**; the **Save** step is what has Claude keep the change you drew.